A developer at a logistics firm is writing a client for a Model Context Protocol (MCP) server over HTTP. Her parser handled the first tool call, but a later call came back as a stream of events and crashed it. She suspected a misconfigured server.

The server was behaving correctly. Under the MCP Streamable HTTP transport, protocol revision 2026-07-28, every client request travels as a separate POST to one URL, called the MCP endpoint. For each request the server decides independently how to answer. It can return `200 OK` with `application/json` and a single JSON object, or it can open a Server-Sent Events (SSE) stream that belongs to that request alone.

Her client must support both forms, so she branches on the response's `Content-Type`. Each POST also has to advertise both types:

```http
Accept: application/json, text/event-stream
```